**Q: Two of the three pre-deployment checks passed on the server cert I issued for our Claude Enterprise MCP tunnel. Good enough?**

No. A server certificate for an MCP tunnel passes only when all three OpenSSL 3 results appear:

* **Trust:** `openssl verify` prints `tls.crt: OK`.
* **Hostnames:** the `subjectAltName` output shows each route's hostname, or the wildcard for your tunnel domain, as a `DNS:` entry.
* **Key:** the comparison of `tls.crt` with `tls.key` prints `key matches` with no passphrase prompt.

With any result missing, hold the deployment. Compare both certificates, the certificate authority's and the server's, with the tunnel's certificate requirements. Then issue a server certificate that passes all three checks.